**Q: I left out the `thinking` parameter on Claude Opus 5 and it's still thinking. Then I disabled it with effort `max` and got a 400. What's going on?**

Both results are expected. On Claude Opus 5, thinking is on by default: omitting `thinking` runs adaptive thinking, exactly as if you had sent `{type: "adaptive"}`. To switch it off you have to send `thinking: {type: "disabled"}`, and Claude Opus 5 accepts that only when effort is `high` or lower. Combining disabled thinking with `xhigh` or `max` effort returns a 400, so either lower the effort or leave thinking on. Note too that Claude Opus 5 never returns raw thinking tokens.